**Q: If a participant declines cloud recording in a Zoom Video SDK session, they just stay in the call unrecorded, right?**

No. According to the Windows Video SDK cloud recording guide in the partner-built Zoom plugin (anthropics/knowledge-work-plugins), declining causes the user to leave the session. When cloud recording starts, participants may need to consent. The choice goes through the `IZoomVideoSDKRecordingConsentHandler` passed to the delegate's `onCloudRecordingStatus` callback: `handler->accept()` accepts the recording, and `handler->decline()` declines it and leaves. The guide shows the two calls together as alternative options:

```cpp
void onCloudRecordingStatus(RecordingStatus status,
                            IZoomVideoSDKRecordingConsentHandler* handler) override {
    if (handler) {
        // Options:
        handler->accept();   // Accept recording
        handler->decline();  // Decline (will leave session)
    }
}
```